A dashboard at a software company flags any group with no roles so that an administrator can follow up. One morning it raises a false alarm about a group that has roles. The developer finds that her code treats a missing value and an empty list as the same thing.

In the Claude API's `RBACGroup` object, `role_ids` is either an array of strings or `null`, and the two cases mean different things. The array lists the RBAC Role IDs attached to the group, so an empty array has none. A `null` means that role data was temporarily unavailable. The right response to `null` is to retry, which distinguishes it from an empty list. Her dashboard should flag only `[]`. This object belongs to the RBAC Groups API, available to Claude Enterprise organizations only.